"It can look at our code, but I don't want it changing files or running commands." That is the condition Hana, who leads a small game-engine team, sets before a colleague tries an automated bug hunt on their asset loader.

The tool options of the Claude Agent SDK address this. In the Claude Cookbook's vulnerability detection agent (Python, `claude-opus-4-7`), the find agent, which searches C source for memory-safety bugs, is given only Claude Code's built-in file-reading tools:

```python
find_options = ClaudeAgentOptions(
    model="claude-opus-4-7",
    cwd=str(TARGET_DIR),
    allowed_tools=["Read", "Grep", "Glob"],
    disallowed_tools=["Bash"],
)
```

With `Bash`, `Write` and `Edit` withheld, the agent stays read-only. It can list files, search them and read them, then describe what it found. Because it has no shell, it cannot compile the code to confirm a crash. A production version would add `"Bash"` for that, inside a locked-down container.